An API key, the loop that calls the model and the toolset object should never live on the desktop that a model controls. That desktop gets its own container or VM for each session, holding no credentials, mounting nothing from the host, and reaching only the hosts its task requires over the network. This arrangement is what isolating the desktop means for the computer toolset (`computer_toolset_20260801`, beta) in the Anthropic Python SDK, where on-screen content can try to trigger consequential actions.